**Bedrock's error tells me to use "the ID or ARN of an inference profile." What are those two things, concretely?**

They are two ways to point at one inference profile, the identifier through which you call a Claude model on Amazon Bedrock's `bedrock-runtime` endpoint. The ID is the short form, a prefix joined by a period to the base model ID, such as `global.anthropic.claude-opus-5-6` for Claude Opus 5.6. The ARN is the long form, with that ID at the end:

```text
arn:aws:bedrock:{region}:{account-id}:inference-profile/{inference-profile-id}
```

Bedrock accepts either one. The HTTP 400 error you quoted appears in most AWS regions when a request carries only the base model ID, and it asks you to retry with a profile that contains this model.